The ID in `anthropic-workspace-id`, a header on Claude API responses, serves two follow-up tasks. First, it confirms the workspace whose usage, cost and rate limits the request counted toward. Second, it leads to the request's resources. Find the workspace's name on the Workspaces page of the Claude Console (`platform.claude.com/settings/workspaces`), then choose that workspace in the workspace picker on a page such as Files to locate its sessions, files, message batches and skills.